**We're deploying an MCP server to the cloud and several clients will connect at once. Which transport fits?**

Streamable HTTP is the one recommended for that setup by the mcp-builder skill's best practices reference in Anthropic's anthropics/skills GitHub repository. It is listed as best for remote servers, web services and multi-client scenarios, including serving multiple clients simultaneously, deploying as a cloud service and integrating with web applications. The transport provides bidirectional communication over HTTP, supports multiple simultaneous clients, can be deployed as a web service, and enables notifications sent from the server to the client.